**Comparing current and original token counts in Python**

To see both the current and the original size of a Claude API conversation that uses threshold compaction (the beta feature that replaces older context with a summary), one counting call is enough. Pass the `compact-2026-01-12` beta and a `compact_20260112` edit to the Python SDK method `client.beta.messages.count_tokens`. The example uses `claude-opus-5-6`, with `messages` holding the conversation so far.

```python
count_response = client.beta.messages.count_tokens(
    betas=["compact-2026-01-12"],
    model="claude-opus-5-6",
    messages=messages,
    context_management={"edits": [{"type": "compact_20260112"}]},
)
current = count_response.input_tokens
original = count_response.context_management.original_input_tokens
```

The original figure is nested under `context_management`, while the current one sits at the top level.